When a workload identity federation rule has been archived and its settings need to differ, the answer in the Claude API is a new rule with the desired settings. Editing the archived one is refused with status 400. That refusal comes from the beta Update Federation Rule endpoint, which partially updates federation rules but excludes archived ones from any update.